# Glossary: terms for naming Claude models on Amazon Bedrock

These entries apply to the `bedrock-runtime` endpoint, which serves the `InvokeModel` and `Converse` APIs.

**Base model ID.** The name Bedrock gives a model, without routing information, such as `anthropic.claude-opus-5` for Claude Opus 5. Sent alone, it fails in most AWS regions with an HTTP 400 error like this:

```text
Invocation of model ID anthropic.claude-opus-5 with on-demand throughput isn’t supported. Retry your request with the ID or ARN of an inference profile that contains this model.
```

**Inference profile ID.** The value you normally pass to call a model. It joins a prefix and a base model ID with a period: `global.anthropic.claude-opus-5-6` calls Claude Opus 5.6.

**Prefix.** One of `global`, `us`, `eu`, `jp` or `au`. Each model takes its own subset of them, and the one you choose determines where AWS routes the request.

**Cross-region inference (CRIS).** The AWS mechanism that carries out the routing that the prefix selects.

**Inference profile ARN.** A longer identifier that Bedrock accepts wherever you would pass the inference profile ID:

```text
arn:aws:bedrock:{region}:{account-id}:inference-profile/{inference-profile-id}
```

**Anthropic model card (AWS).** The AWS page for one model. It lists the inference profile IDs and the regions in which each works, and it can also show regions where the base model ID works unprefixed. Because AWS introduces further prefixes during a model's life, a card can disagree with the prefix table that Anthropic publishes.

**Deprecated, Retired.** Lifecycle terms defined on Anthropic's Model deprecations page. On a partner-operated platform the partner sets the dates, so Bedrock's schedule may not match the Claude API's. Amazon Bedrock's model lifecycle page holds the current retirement date for any model on Bedrock.